**I submitted 300 product descriptions as a Claude API batch. The error count is zero, yet a few rows in my spreadsheet are blank. How do I find them and get them filled?**

Look inside the successes. When Claude refuses a request in a batch, the result type is `succeeded`, so a refusal adds nothing to your error count even though there's no answer to put in the row.

Walk through each `succeeded` result and read its `stop_reason`, the field that says why the response ended. The ones with `refusal` are your declined requests. Collect those requests and resend them.

For future runs, build this pass into the script that fills the spreadsheet, so that a succeeded result is only written out after its `stop_reason` has been checked.